**Q: I'm building on Managed Agents and assumed I'd have to write my own page-downloading tool. True?**

No. Managed Agents already includes the web fetch tool, which lets Claude retrieve webpages and PDFs. It belongs to the agent toolset and is on by default once that toolset is added. It is available on all models on three platforms: the Claude API, Claude Platform on AWS, and Claude Models on Google Cloud (Anthropic managed).

The settings are narrower than in the Messages API. Domain lists (with no paths) and `max_content_tokens` go on the toolset's `web_fetch` entry. `max_uses`, `citations` and `cache_control` are not available in Managed Agents, so a design that relies on citations or a fetch cap should use the Messages API version of the tool.